A yoga instructor has forty minutes of class footage and wants a short, tidy version for her students: the dead air at the start removed, a few cuts between poses, and smooth changes from one sequence to the next. She would like the result as an ordinary video file.

Video Editor AI, a plugin listed in the Claude marketplace, is described in its listing as a clip editing studio. According to that listing, it trims and edits a video from the user's MegaScenes library, applies cuts, transitions and effects, and saves the result as a finished MP4. The video she edits therefore comes from her MegaScenes library. The listing also states that the initial renderer, the part that produces the output file, uses no generative media model. She installs the plugin with the listing's Add to Claude button.